A team deciding how to cache tool output from both a Go service and a C# service will find different limits in the Claude API's beta tool runner, the SDK helper that runs tools for Claude. From Go, the prompt caching marker `cache_control` can go on the content blocks that a tool handler returns, which sit inside the result. From C#, there is currently no supported way to add it before the result is appended, because the runner assembles the result itself. What the two share is that neither exposes the outer `tool_result` block for editing.